**Is there a way to have one agent improve another from its transcripts? And how would I know it isn't just gaming the tests?**

There is, and Anthropic says many of the agents it deploys use such a self-improving loop. In "Don't let infrastructure slow down your agent build", a second agent reads many stored transcripts of the first agent's runs, looks for common failure modes, and turns the most important ones into evals. It then hillclimbs on those evals, iterating toward target outcomes by adjusting the first agent or its architecture. To answer your second question, keep some evals out of the loop as a holdout set. Results on that set tell you whether the agent is improving or overfitting.